An onboarding coordinator at an accounting firm is writing first-day instructions for new hires and has left a blank for "how to log in to Claude". The firm deploys Claude Desktop on 3P with Amazon Bedrock Mantle, Amazon Bedrock's Anthropic-native API surface, which authenticates with a bearer token.

The blank can be deleted. On first launch, Claude Desktop shows a welcome screen, and the user clicks its button to continue. With Mantle, users are never prompted to sign in.

The credential belongs to the administrator's side: the bearer token is distributed in the managed profile as `inferenceBedrockBearerToken`, or supplied at runtime by a credential helper. Re-authentication happens only when the administrator rotates the bearer token in the managed profile. The coordinator's instructions can be two steps: open the app and click the button on the welcome screen.